**Design note: per-session experiments on a shared agent**

*Context.* Several services create Claude Managed Agents (beta) sessions from one agent. We want occasional sessions that differ from the rest, and we don't want those trials to produce agent versions or disturb the other services.

*Decision.* Experimental sessions pass `agent` as an `agent_with_overrides` object. Its changes are limited to the session being created. The stored agent keeps its configuration and version number, so sessions elsewhere see no difference.

*Pattern A: different model, no system prompt (Python SDK).*

```python
override_session = client.beta.sessions.create(
    agent={
        "type": "agent_with_overrides",
        "id": agent.id,
        "model": {"id": "claude-sonnet-5-6"},
        "system": None,
    },
    environment_id=environment.id,
)
```

We log `override_session.agent.model.id` and `override_session.agent.system`, which hold the values that the session really uses.

*Pattern B: US inference for one session.* The `inference_geo` setting determines which geography serves a session's model requests.

```python
session = client.beta.sessions.create(
    agent={
        "type": "agent_with_overrides",
        "id": agent.id,
        "model": {"id": "claude-opus-5-6", "inference_geo": "us"},
    },
    environment_id=environment.id,
)
```

The model `id` appears again here because the new `model` object fully supersedes the agent's. We confirm the pin through `session.agent.model.inference_geo`.

*Consequences.* Any `model` override decides the geo pin, whether or not it mentions one. Pattern A omits `inference_geo`, so a pin on the agent would not apply, and the workspace's `default_inference_geo` would govern that session. Pattern B's value is validated at creation against the workspace's `allowed_inference_geos`.

*Traceability.* The response's `agent.id` and `agent.version` identify the base agent and version even after overrides, so we record them with each experiment.